Yuki, a technical writer, retypes the same corrections after a slash command every day and wants them applied automatically. Her Claude Code mod already tidies the text of ordinary messages.

A `/command`'s arguments are changed through the `command.run` event. A hook, the JavaScript handler a mod registers for an event, passes a modified copy of the event `e` to `next`, where `newArgs` holds the arguments she wants:

```javascript
return next({ ...e, args: newArgs })
```

There is a second step. Any `prompt.submit` hook that rewrites `text` should then skip the rewrite for commands, which it recognizes because `e.command` is set:

```javascript
on('prompt.submit', async ($, e, next) => {
  if (e.command) return next(e)
  return next({ ...e, text: e.text.trim() })
})
```

The `e.command` field requires Claude Code v2.1.299 or later.